**Q: If I describe an app idea to Claude, do I get a mockup or something I can really click around in?**

You get a fully interactive application. Claude builds it to match your specifications, so it is browsable, clickable and styled to the design standards you described. Claude Academy's bucket list example shows what that looks like. The app Claude produced had category filtering across Wonder, Adventure, Craft and Achievement, a toggle between Browse and My List views, and experience cards showing timeframe and relative cost. Clicking any card added it to the list, and the saved count updated automatically. It also came populated with experiences ranging from the Northern Lights to Japanese tea ceremonies.